`onJoinConfirm`, `onParticipantEvent`, `onActiveSpeakerEvent`, `onSharingEvent` and `onLeave` are event callbacks on an `@zoom/rtms` client, shown in the partner-built Zoom plugin's RTMS SDK Quickstart. They report join confirmation, participant events, a change of active speaker, screen sharing starting or stopping, and the end of the session.

```javascript
client.onJoinConfirm((reason) => {
  console.log(`Joined meeting: ${reason}`);
});
client.onParticipantEvent((event, timestamp, participants) => {
  participants.forEach(p => console.log(`Participant ${event}: ${p.userName}`));
});
client.onActiveSpeakerEvent((timestamp, userId, userName) => {
  console.log(`Active speaker: ${userName}`);
});
client.onSharingEvent((event, timestamp, userId, userName) => {
  console.log(`Sharing ${event}: ${userName}`);
});
client.onLeave((reason) => {
  console.log(`Left meeting: ${reason}`);
});
```